**Q: How do we request the Salesforce in Claude plugin? I was about to email Anthropic.**

The request goes through AgentExchange instead, and it comes from admins on your organization's Salesforce account. A Salesforce admin fills out the form there to request access to the Salesforce in Claude plugin. Admins then receive an acceptance email containing a link to a Salesforce help article with setup instructions, and they need to complete those instructions.

That finishes the first step, after which a Primary Owner or Owner of your Claude organization can enable the plugin. The plugin is in beta on all paid Claude plans, Salesforce approves organizations through its beta sign-up, and eligibility requires access to the latest Sales Cloud enterprise edition.